Working on a laptop, an engineer is building a Go command-line tool that turns commit history into release notes with Claude. He wants to watch a record of each call appear in his terminal.

OpenTelemetry tracing in the Anthropic Go SDK fits, paired with a console exporter. A span is the timed record of one operation, and this setup prints each SDK span to the console:

```go
exporter, err := stdouttrace.New(stdouttrace.WithPrettyPrint())
if err != nil {
    panic(err)
}
provider := sdktrace.NewTracerProvider(sdktrace.WithSyncer(exporter))
defer provider.Shutdown(ctx)
otel.SetTracerProvider(provider)
otel.SetTextMapPropagator(propagation.TraceContext{})

client := anthropic.NewClient()
```

The code builds the exporter, hands it to a tracer provider, defers the provider's shutdown, and registers the provider globally before any traced call. The propagator line is needed because OpenTelemetry for Go registers none by default, and without one the SDK sends no `traceparent` header.